Attributing Messages API requests to the end customers who reach Claude through your product takes code changes, including code that creates user profiles. Claude can help make those changes using the `claude-api` Agent Skill, specifically the copy bundled with the latest version of Claude Code. The subcommand for this setup is `user-profiles`:

```text
/claude-api user-profiles
```